List scheduled meetings is the only endpoint in the ScheduleMeetings group of Zoom Revenue Accelerator in the Zoom plugin's granular-scopes reference, found in Anthropic's knowledge-work-plugins repository. Its listed granular OAuth scopes are `zra:read:list_conversations` and `zra:read:list_conversations:admin`. These are conversation-listing scopes, identical to the pair given for the List conversations endpoint, so the scope name mentions conversations rather than meetings.